**Q: I keep seeing "raw recording" mentioned for Zoom bots. What is it, and does the Zoom plugin for Claude cover it?**

It does. The Zoom plugin, a partner-built plugin in Anthropic's knowledge-work-plugins repository on GitHub, has a use-case guide titled "Raw Recording" under its general skill, at `partner-built/zoom-plugin/skills/general/use-cases/raw-recording.md`. The guide defines raw recording as capturing unprocessed audio and video frames directly from the Zoom SDK. Because your code receives the frames themselves, you can build your own recording solution, run AI processing on them, or send them into a media pipeline. The guide applies this to raw audio and video data from both Zoom meetings and sessions.